**Q: Besides deployments, what does the Bitrise MCP plugin offer for CodePush updates themselves? I'd like to check on an update's status and see some numbers.**

The tool for status is `codepush_get_update_status`, and the tool for numbers is `codepush_get_metrics`. Both appear among the tools that the Claude marketplace lists for Bitrise MCP, a plugin that lets an AI assistant manage mobile app delivery on Bitrise.

Five more tools concern CodePush updates. `codepush_generate_update_upload_url` is named for generating an upload URL for an update. `codepush_get_update` and `codepush_list_updates` are named for retrieving one update and listing several. `codepush_patch_update` and `codepush_delete_update` are named for patching and deleting an update. These update and metrics tools are separate from the plugin's deployment tools, such as `codepush_create_deployment`.